Amara is adding a slash menu to a chat client for a newsroom. She fetched the server's templates, got back names and argument lists, and can't see where the text for the conversation is supposed to come from.

She has made only the first of two calls. The Model Context Protocol (MCP) splits the work on prompts, which are reusable templates that servers provide, between two methods. `prompts/list` is for discovery: it returns an array of prompt definitions, including the arguments that each prompt accepts. `prompts/get` retrieves one prompt and returns an array of prompt messages.

Amara's client therefore uses `prompts/list` to build the menu and the input fields. When a reporter picks an entry such as "Draft an email" and fills in its arguments, the client sends `prompts/get` to the server and receives the messages. The reporter's explicit choice starts that step, since prompts are user-controlled.